Every week Dona Célia sends money to the suppliers of her market stall, and she sometimes loses track of who is saved in her contacts and how much she is allowed to send. Her grandson uses Claude and offers to check whether her bank's plugin has anything for this.

Her bank is PicPay, and the PicPay plugin on the Claude marketplace lists three tools for Pix:

```
pix_contacts_list
pix_keys_list
pix_limits_get
```

The names point to Pix contacts, Pix keys and Pix limits. Two of them end in _list and one ends in _get. The contacts and limits tools match the two things Dona Célia asked about. These three are part of the 17 tools shown on PicPay's listing at claude.com/marketplace/plugins/picpay, where her grandson also finds the "Add to Claude" option.